Say a client began executing a custom tool for a Claude Managed Agents session, lost its stream, and reconnected before posting the result. The session's history shows that call with no result, yet starting it again would repeat the work. The client's own record of started calls identifies this case. The rule for calls found in the event history is therefore to leave alone those with a result or already started, and to answer the rest. Async tools come with separate reconnect guidance.